A worker started with Anthropic's `ant` CLI sometimes needs its file tools (`read`, `write`, `edit`, `glob`, `grep`) to reach directories beyond `--workdir` and the session's memory stores. Since release 2.21.0 on 2026-12-16, the beta commands `ant beta:worker run` and `ant beta:worker poll` have accepted extra directories, each given as an absolute path. Escaping those directories with `..` or through a symlink remains refused, and a worker launched without the option behaves as before. The option is `--allowed-root`, written once for every additional directory:

```sh
ant beta:worker run --workdir /home/dev/project --allowed-root /home/dev/libs
```